Vision support extends to six Claude 4.x models, in addition to the 5 generation. Vision is the stable feature for sending images to Claude as input. Four of the six are Opus models: `claude-opus-4-8`, `claude-opus-4-7`, `claude-opus-4-6` and `claude-opus-4-5-20251101`. Sonnet is represented by `claude-sonnet-4-6` and Haiku by `claude-haiku-4-5-20251001`. Any of these IDs can be the `model` in a request that contains `image` content blocks.